**Q: Got a second laptop, same login, opened Claude in Excel. History's empty. Sync broken?**

Nothing is broken, because there is no sync for chat history. Claude for M365 keeps conversations in browser storage on each device, inside the webview that Office provides, and they don't travel between devices or browsers. Opening the add-in on a second device therefore shows no conversations, even for the same person.

Your earlier chats are still on the first laptop. Anthropic does not back up this data, so a device that is rebuilt, reimaged, or handed to someone else loses it unless you export it first.